**Why the usual steps change once turns can be resumed**

An application that calls tools, keeps message threads, submits work to the Message Batches API or relies on the SDK has extra rules to follow after it starts resuming unfinished Claude turns. With tools, retrying a resuming request can run server tools again. On a message thread, a continue request from a paused response fails with `resumption_token_required` if it has no token and empty `messages`. These rules come from Resumable Messages, in beta with the header `resumption-2026-10-08`, whose troubleshooting fixes replace other features' steps for the same stop.